An advisor who asks for prep on "The Harrington IRA" should get a document about that one account, while an advisor who asks about "the Harringtons" should get one about the household. Either scope is acceptable, and Claude is instructed not to switch between them silently, whether by expanding an account into its household or shrinking a household down to a single account. This instruction to follow the advisor's chosen grain literally appears in the `pre-meeting` skill of the Claude for Financial Advisors plugin.